**Which newer model keeps Claude Opus 5.5's thinking, effort, and tool choice settings?**

A team running coding agents for extended sessions on Claude Opus 5.5 may want to upgrade without reworking how it configures thinking, effort, or tool choice. All three kinds of setting are accepted unchanged by Claude Opus 5.6 (`claude-opus-5-6`), whose intended uses are long-running agentic coding and knowledge work. Other differences can still break existing code, and Claude can be asked to list them without editing anything:

```text
/claude-api list what breaks moving to claude-opus-5-6. Don’t edit code.
```